Dmitri tests Android builds for an online music school. A developer has swapped in a newer release of Zoom's video library and says that nothing else in the project needs a second look. Dmitri is writing the upgrade checklist and wants to know what else belongs on it.

Two items come from the Zoom plugin for Claude, a partner-built plugin hosted in the anthropics/knowledge-work-plugins repository on GitHub. Its Android versioning reference for the Zoom Video SDK states: "Revalidate proguard/R8 rules and permissions whenever upgrading."

The first item is the project's ProGuard/R8 rules, and the second is the app's permissions. The word "whenever" sets the condition: the check applies to every upgrade of the Zoom Video SDK for Android. Dmitri adds both lines to the checklist as standing steps, to be repeated each time the SDK version changes.